# Receiving a Claude response incrementally in TypeScript, Python or Ruby

Developers who want a Claude Messages API response delivered incrementally over server-sent events have a recommended helper in the TypeScript, Python and Ruby SDKs. It switches streaming on and gathers the events into the final message; its name is `messages.stream()`. Enabling streaming directly gives a different result, because the SDKs then hand back a raw event stream. The underlying request field is the optional boolean `stream`, set to `true`.